An inventory spreadsheet at a car-rental franchise lists every Kubernetes object that belongs to the link between Claude and the fleet database. One cell is empty, because nobody knows what the object holding the certificates is called.

With MCP tunnels in Claude Enterprise, the name follows from the install. On Argo CD, the tunnel stack's setup component saves the certificates in a Secret that carries the Argo CD Application's name, so an Application called `mcp-tunnel-3` has its certificates in a Secret called `mcp-tunnel-3`. Helm follows a matching pattern for a new install that gets its own name: you use that name for the release and for the namespace, and the certificates' Secret takes it too. The franchise can fill in the cell by reading the Application name, or the new Helm install's name.